Consider a codebase with one service on Claude Opus 4.5 and another that sends `speed: "fast"` to Claude Opus 4.8. The first was affected by the deprecation announced on November 23, 2026. The second began receiving errors on November 30, 2026, when fast mode was removed for that model. The same model resolves both cases: Claude Opus 5.5 was the recommended replacement for Opus 4.5 and the way to retain fast mode.